**Q: We had a busy stretch: one person started mid-period, one left, and one is out on leave. How does Anthropic's payroll-prep skill deal with roster changes like those?**

The payroll-prep skill in Anthropic's Small Business plugin tells Claude to pull the active employee list and compare it to the last run, then confirm details for each change. For the mid-period new hire, Claude is to confirm the start date and that hours before that date are excluded. For the termination, it confirms the final date, any unused PTO (paid time off) payout if one is owed, and whether state rules give the final check different timing. For the person on leave, it confirms whether the leave is paid or unpaid and whether PTO is being drawn.